Mei works on a news site whose web servers are run as a group built from a shared blueprint. She needs to see which groups exist, which machines belong to them, and what the blueprint specifies.

The Google Compute Engine MCP server on the Claude marketplace, a server that gives Claude named tools, lists two families that fit. For instance group managers, which look after groups of instances (virtual machines), it has:

```
get_instance_group_manager_basic_info
list_instance_group_managers
list_managed_instances
```

For instance templates, the blueprints, it has:

```
list_instance_templates
get_instance_template_basic_info
get_instance_template_properties
```

Mei's question about groups and their members lines up with the first three names, and her question about the blueprint's details lines up with the template tools, especially get_instance_template_properties.